**Why all the files? Can't the hillclimb loop just remember things in the chat?**

*Also, we have a results folder from last quarter's eval of our Claude app, and I'd hate to restructure it.*

An eval hill-climbing loop runs for many rounds and possibly across several sessions. Its state goes on disk so that it survives interruption and so that you can see the history of what was tried.

Your existing folder and file layout stay as they are. The condition is about content: each run must produce, per case, the full transcript, `model`, `usage` and the grade dict, all from the same model call. The `.claude/hillclimb/<flow>/` layout is the default only when starting fresh.